An `invalid_request_error` on a Claude Messages API request that declares `computer_toolset_20260801` or `browser_toolset_20260801` has several possible causes. The entry may include `input_examples`, or it may set `strict: true`; toolset entries support neither. Another cause is an attempt to force a call by naming the toolset or a member in a `tool_choice` of type `tool`. The fix for that case is to change `tool_choice` to `auto`, `any` or `none`.